**Deal Desk: a research team made of agents**

Deal Desk is a workshop sample for Claude Managed Agents. It lives in the `production-ready-agent/` folder of Anthropic's `anthropics/cwc-workshops` repository on GitHub, a collection of materials from Anthropic-run Code with Claude workshops. The app puts a chat-first interface over a multi-agent team that researches mergers and acquisitions (M&A), and it is built on the Claude Managed Agents API. Every company and financial figure in it is fictitious. The code is not maintained, and contributions are not accepted.

The team is led by a coordinator agent, which hands work to four research sub-agents running in parallel. The coordinator also reads lessons from prior deals out of a memory store, and its output is a graded investment thesis. It can reach Linear, where diligence issues are kept, through MCP combined with a Vault.

On the user's side, the interface streams every event from the session. A person can confirm gated tool calls (calls that wait for the user's confirmation), define outcomes inline, and switch by tab into the thread of any sub-agent.

The Linear connection is optional. With it enabled, the coordinator reads open diligence issues over MCP while a Vault holds the end user's Linear token. Turning it on takes five steps: fill in `LINEAR_API_KEY` and `LINEAR_TEAM_ID` in `.env`, run `./bin/seed-linear.sh` to create some fictional diligence issues, create a Vault that holds the same token, set `VAULT_ID`, and switch "MCP" on in the New Session modal.